**Briefing: "Trust, but verify"**

*Subject.* "Trust, but verify" is the third rule in "The Claude Code guide for startups," which Anthropic published on August 20, 2026. The guide presents it as the necessary corollary to Rule 2, "Automate the tedium," and states it this way: a process can't be automated unless there is a reliable means of monitoring and verifying the outcome.

*What it rules out.* None of the startups featured in the guide have agents merge to main and hope for the best. Many work in highly regulated industries and require strong governance frameworks.

*Evidence from founders.*

- Artemis Security co-founder Dan Shiebler said the company's faster deployment works only because it invested deeply in testing infrastructure, codebase organization and team knowledge systems that let agents ship end to end. He called the result a flywheel: "structure your codebase, knowledge base, and team the right way, and every contribution compounds."
- Victor Hunt, co-founder and CEO of Zingage, recounted an early period when his team gave Claude full autonomy; he did not name a model version. By his account it shipped plausible code quickly but "drifted from our architecture in ways that looked right but weren't." The team responded by writing down every invariant: how it frames problems, what has to be true no matter what, and how to prove something works instead of trusting a confident answer. That came to 567 lines.
- Cainex pairs agents with deterministic checks to read medical records and produce the codes that direct hospital billing. Its co-founder and CTO, Uriah Israel, said a wrong code is not a typo but "a billing and compliance event," and that this single fact governs how the company builds.